The Bedrock Edition of Anthropic's Prompt Engineering Interactive Tutorial links to an answer key kept as a Google Sheets spreadsheet. Its README adds a caveat about that key: "While this answer key is structured for 1P API requests, the solutions are the same." A learner working through the course on Amazon Bedrock will therefore find the key laid out for 1P API requests, while the solutions in it still apply to the Bedrock Edition.